A wealth adviser is tired of notes that say a company "did better than expected" without saying by how much or for what reason. The earnings command in the equity-research plugin of Anthropic's anthropics/financial-services repository specifies a beat/miss analysis, meaning a comparison of reported results with what was expected. Revenue and earnings per share (EPS) are each set against consensus estimates and quantified in dollars or percent:

```
Revenue vs consensus: Beat/Miss by $X or X%
EPS vs consensus: Beat/Miss by $X or X%
```

Key segment performance is compared with expectations as well. The last item on the list is "Explain WHY results differed", with the capitals in the command itself, so Claude is told to give the adviser causes along with the size of the gap.